**Start-of-session checks for long-running computer use agents**

Start-of-session verification applies to agents built on the Claude API computer use tool, the feature for desktop control through screenshots, mouse and keyboard, when their work spans multiple sessions. Each new session should begin with an end-to-end check, in addition to the check that follows implementation. The reason is coverage: browser-based checks expose regressions from prior sessions that code-level review alone misses. Anthropic's engineering article "Effective harnesses for long-running agents" gives more detail on this practice.